The GitHub trigger on a Claude Code cloud scheduled task (research preview) runs the task on repository events. On `pull_request.opened`, it can power custom code review: the task applies the team's own checklist, leaves inline comments for security, performance, and style issues, and adds a summary comment. On `pull_request.closed`, filtered to merged PRs in one SDK repository, it can power a library port: the task ports the change to a parallel SDK in another language and opens a matching PR.